After a rejected request cost him an afternoon, a backend developer called Idris drafts a patch for the Anthropic SDK for TypeScript. It repeats the server's checks before sending, fills in blanks in what the caller passed, and throws whenever a reply contains a value the library has never seen. He asks how reviewers will take it.

All three ideas are listed as Important findings in `REVIEW.md` of anthropics/anthropic-sdk-typescript. Repeating the server's checks is a client-side copy of validation that the API does. Filling in blanks falls under code that validates, reorders, defaults or drops part of a request the caller built. Throwing on the unfamiliar is code that fails on an enum member, union variant or field that this SDK version does not know.

To avoid those findings, Idris leaves validation to the API, keeps the caller's request as built, and writes code that doesn't fail on unknown values.